`BetaExternalStorage` is the Claude API's beta object for External Storage. It represents a storage bucket that lives in the organization's own cloud account. External Storage is attached to Workspaces, and from each Workspace it is attached to, Anthropic writes inference data into the bucket. The Update External Storage endpoint, which renames the storage or clears its name, returns this object.